For her weekly status notes, Farah wants her Claude Code extension to gather what was discussed today and what was discussed in Tuesday's session on the same project. So far she has copied text out of old conversations by hand.

Claude Code 2.1.333 (November 30, 2026) added a call for mods, the plugin code that uses Claude Code's `$` API:

```js
$.session.messages({ id })
```

It serves two purposes. For the running session, it reads the rows since the last compaction, each with a handle. It can also read another saved session of the project, and that use was added for mods in terminal sessions.

Farah runs her mod in the terminal to pull Tuesday's session. For today's session, she keeps in mind that the rows start at the most recent compaction.